**Questions and answers: experimenting with Claude at DoorDash**

The answers below come from an Office Hours conversation between Boris Cherny, creator of Claude Code at Anthropic, and Andy Fang, co-founder and CTO of DoorDash.

*Who should be allowed to experiment?*
Cherny said engineering leaders regularly ask whether to give everyone tokens or to begin with a pilot in part of the organization. He usually recommends tokens for everyone, since nobody knows who will produce the innovation.

*Where can DoorDash staff run Claude in the cloud?*
On Flex, an internal platform DoorDash built using the Claude Agent SDK and Claude models. Fang said it supplies virtual machines in the DoorDash cloud for security-approved Claude sessions with access to the right tools. The company's AI code review agent runs on it as well.

*Did every push go to plan?*
No. DoorDash set goals for designers to ship code to production as part of bringing engineering-adjacent functions onto Claude, and Fang said it did not go 100% smoothly. He considered the direction very good, since designers had to work out how to embed themselves directly in software development.

*Are failed experiments shared?*
Fang wants them to be. He said each team needs its own channels and forums where people are comfortable airing wins and shortcomings alike, and that a failed workflow or a token-wasting integration is just as important to show as a success.

*Why does DoorDash favor written artifacts over all-hands talks or team Slack channels?*
A written account of an AI workflow can go to the whole company, Fang said, and agents can learn from it. He conceded that uniform enforcement is hard at DoorDash's size.